Business rules mined from legacy code, an interactive map, an assessment and a plan that the user approves are the early outputs of one guided modernization process in the Claude marketplace on claude.com. A user receives them after starting with the `/modernize` command, ahead of any upgrade, rewrite or rebuild. The plugin that produces them is Code Modernization.